# Decision guide: which array reports a Claude Desktop configuration change?

The `claude_desktop_deployment_configuration_updated` activity, returned by the Compliance API endpoint `GET /v1/compliance/activities`, includes two optional arrays of setting paths. Both name settings whose value the update added, changed or removed, and neither ever carries a value. These questions lead to the right one.

**Does the setting decide whose provider, project, account, tenant or client the desktop apps use, without being a URL?** Look in `identity_settings_changed`.

**Does it name something on members' machines?** Look in `local_execution_settings_changed`. This group holds a credential helper program, a headers helper, a local MCP server's command, arguments or environment helper, and a cloud SDK directory, file, CLI or named profile.

**Does it decide what may run there without asking, or where it may connect?** The answer is again `local_execution_settings_changed`. It covers a managed server's tool permissions and sign-in mode, the local-server and always-allow switches, extension loading and signing, auto mode, the disabled built-in tools and the workspace egress allowlist.

**Does it decide which managed MCP servers a group's members are given?** That is also reported in `local_execution_settings_changed`, as `group_settings["<group id>"].mcp.managedServers`. A change to the groups' priority order appears there as `group_settings.entries`.

| Setting path | Array |
|---|---|
| `inference.provider` | `identity_settings_changed` |
| `inference.credential.command` | `local_execution_settings_changed` |
| `mcp.localStdioEnabled` | `local_execution_settings_changed` |
| `mcp.managedServers["<server name>"].toolPolicy` | `local_execution_settings_changed` |
| `group_settings.entries` | `local_execution_settings_changed` |

A path prefix does not settle the question: two rows start with `inference.` and land in different arrays. Local-execution paths are reported both organization-wide and per group.